**An async generator as the `prompt` of `query()` (TypeScript)**

In the TypeScript Claude Agent SDK, the `prompt` of `query()` can be an async generator that yields `SDKUserMessage` objects. This is streaming input: the session stays open and receives each message that the generator yields. Between yields, the generator should wait for the user's next message.

```typescript
import { query, type SDKUserMessage } from "@anthropic-ai/claude-agent-sdk";

async function* messages(): AsyncGenerator<SDKUserMessage> {
  yield {
    type: "user",
    message: { role: "user", content: "Explain in two sentences what a message queue does." },
    parent_tool_use_id: null,
  };
  // Wait here for the user's next message, then yield it.
}

for await (const message of query({ prompt: messages() })) {
  console.log(message.type);
}
```